`skillCreationEnabled` set to `false` prevented an offer that Claude Desktop v20.10192.0 (2026-12-29) added for third-party (3P) deployments: Claude proposing to turn steps that a user often repeated into a skill. The same release changed plugin suggestions. When Claude suggested a plugin, its reply waited up to ten minutes for Add or Not now, and could then use the skills of a plugin that the user added.